**A pinned dependency and a mass-email tool**

A sports club's newsletter service, written in Go, gives a Claude Managed Agents agent a custom tool that emails every member. A volunteer approves or rejects each send. The project's SDK version was pinned long ago, and the developer is about to let the SDK execute the tool automatically.

The feature for that is the session tool runner, created with `client.Beta.Sessions.Events.NewToolRunner`, which runs allowed custom tool calls, sends their results and reconnects. It should be used with the latest Go SDK, because an older runner can run a call that was denied. For this club, that could mean a rejected email going out. The SDK is installed with:

```bash
go get github.com/anthropics/anthropic-sdk-go/v2
```

The volunteer's decision still travels through the service's own event loop, since the runner doesn't send confirmations.